One Terraform configuration can act as your usual Claude API identity and also as a second login, even one in another organization. Sign in once with `ant auth login --profile research` to create the second profile. Then declare another `provider "anthropic"` block holding `organization_id = var.research_organization_id` and `profile = "research"`, which limits it to that profile alone. Adding `alias = "research"` marks it as the extra identity's block. Repeat with one aliased block per additional identity.